**Q: I'm looking at Claude Code's own outgoing requests from my mod's `http.fetch` hook. Will the body I see be compressed, and can I switch compression off?**

You see it uncompressed. On Claude Code's own requests, meaning those with a `next.origin` of `{ plugin: 'engine', tier: 'core' }`, the field `e.init.compress` is set when Claude Code compresses the body after your hook has run. At that point `e.init.body` still holds the uncompressed body.

To have the body sent without compression, clear the field in the event you pass along. In JavaScript:

```js
next({ ...e, init: { ...e.init, compress: undefined } })
```

These events and fields require Claude Code v2.1.321 or later. Where the built-in guard is loaded, the hook doesn't get these events unless your mod counts as your organization's.